Bennett et al. (Nat Commun 2023) measured what AlphaFold2 (AF2) filtering adds to protein binder design. Applied retrospectively, it would have raised success nearly 10-fold, and two prospective AF2-filtered libraries had 8- and 30-fold higher success than physics-filtered ones. The study also found that Rosetta ddG "remains an effective filter" but discriminated worse than AF2 pAE (predicted aligned error). Separately, Watson et al. (2023) attribute one of RFdiffusion's two orders of magnitude to AF2-type confidence filtering.